# Phrasebook: saying the same thing to Claude in seven SDK languages

Developers who switch between Anthropic SDKs can look up each intention here. The examples target Claude Opus 5.6 on the Messages API, where a basic request carries a model, a token maximum and a list of messages.

**"Install the SDK."** Run `pip install anthropic` (PyPI), `npm install @anthropic-ai/sdk` (npm), `dotnet add package Anthropic` (NuGet), `bundle add anthropic` (RubyGems), `go get github.com/anthropics/anthropic-sdk-go/v2` (Go), or `composer require "anthropic-ai/sdk" "guzzlehttp/guzzle:^7"` (Packagist). Java declares `implementation("com.anthropic:anthropic-java:3.27.0")` from Maven Central.

**"Use Claude Opus 5.6, up to 1024 tokens."**

| Language | Model | Limit |
| --- | --- | --- |
| Python | `model="claude-opus-5-6"` | `max_tokens=1024` |
| TypeScript | `model: "claude-opus-5-6"` | `max_tokens: 1024` |
| Ruby | `Anthropic::Model::CLAUDE_OPUS_5_6` | `max_tokens: 1024` |
| PHP | `Model::CLAUDE_OPUS_5_6` | `maxTokens: 1024` |
| Java | `Model.CLAUDE_OPUS_5_6` | `.maxTokens(1024)` |
| C# | `Model.ClaudeOpus5_6` | `MaxTokens = 1024` |
| Go | `anthropic.ModelClaudeOpus5_6` | `MaxTokens: 1024` |

The Java limit is set on `MessageCreateParams.builder()`.

**"Here is what the user said."** Four languages (Python, TypeScript, PHP and Ruby) pass a simple map of `role` and `content`, such as PHP's `['role' => 'user', 'content' => 'Hello, Claude']`. The remaining three use SDK helpers: `anthropic.NewUserMessage(anthropic.NewTextBlock("Hello, Claude"))` in Go, `.addUserMessage("Hello, Claude")` on the Java builder, and `UserMessageParam` in C#.

A full C# sentence puts the entries together:

```csharp
using Anthropic;
using Anthropic.Models.Messages;

var client = new AnthropicClient();
var message = await client.Messages.Create(new()
{
    Model = Model.ClaudeOpus5_6,
    MaxTokens = 1024,
    Messages = [new UserMessageParam { Content = "Hello, Claude" }]
});
Console.WriteLine(message);
```